`Office.AutoShowTaskpaneWithDocument` is an add-in setting that Claude for M365 can write into an Excel, PowerPoint, or Word document. It asks Office to open the Claude task pane when the document opens. Microsoft supports automatic opening only for add-ins that are centrally deployed or sideloaded, and only for people who already have that add-in.